Lena, a market researcher, often leaves Claude working on long jobs in the desktop app. When IT announced a tighter deadline for installing new versions, she worried that a forced restart would cut a job off halfway, and she began planning her work around guessed restart times.

She doesn't need to. Claude Desktop enforces updates by restarting itself when a downloaded update is still uninstalled after 72 hours, or after the shorter window of 1 to 72 hours set with `autoUpdaterEnforcementHours`. With or without that key, the enforced restart waits while Claude is working on a task. It also waits while the update server gives no answer.

What the key does remove is the wait for a pause in user activity, so Lena's own typing or reading won't postpone the restart once the window ends.